**Q: Using Claude Code with Bedrock and it's complaining about a content type on the stream. What does it want?**

It wants `application/vnd.amazon.eventstream`. That is the content type Claude Code expects on Bedrock streaming responses. When a response arrives with any other content type, you get this error:

```
Bedrock streaming response has content-type "..."; expected "application/vnd.amazon.eventstream"
```

The first quoted value is the content type the response actually had, so you can compare it with the expected one. Claude Code classes this as a network error. It is not in the authentication group that holds messages such as `AWS credentials expired or invalid`.